The custom role endpoints of the Admin API turn role IDs into names and permissions. The IDs come from `role_ids`, the field on a Claude Enterprise group that lists its attached custom roles. `GET /v1/organizations/rbac_roles/{rbac_role_id}` reads a role, and `GET /v1/organizations/rbac_roles/{rbac_role_id}/permissions` reads what it grants. Not every ID resolves: groups are shared across the parent organization, but each organization keeps its own role catalog. A role belonging to a different organization under the parent returns 404 for your key.